The computer toolset, the beta class for computer use in Anthropic's Python and TypeScript SDKs, is available as of October 2026 on the Claude API and on Claude Models on Google Cloud (Google managed). Amazon Bedrock, Microsoft Foundry and Claude Platform on AWS have the earlier beta tool versions instead. Those versions take a different `tools` entry and a beta header, which is a request header that turns on a beta feature.